`span.model_request_start` is the trigger event in `interrupt.ts`, the TypeScript reference example for interrupting a Claude Managed Agents session. As soon as the example sees that event on the stream, it sends `user.interrupt`. It then drains the stream to idle and finally verifies via `sessions.retrieve()`. The trigger step has this shape:

```ts
if (event.type === 'span.model_request_start') {
  await client.beta.sessions.events.send(session.id, {
    events: [{ type: 'user.interrupt' }],
  })
}
```